Details about each invite can be read from the objects that the Claude API returns when an organization's invites are listed. In an example response, the address is in `email`, the role in `role` and the state in `status`, while the timestamps are `invited_at`, `expires_at` and `accepted_at`. `rbac_group_ids` holds an array of strings, and `created_by` is shown as a `"user_actor"` object with a `user_id`. The object has `type: "invite"` and an `id` such as `invite_015gWxCN9Hfg2QhZwTK7Mdeu`. It comes from List Invites, `GET /v1/organizations/invites`, in the beta organization API.